**Interview Practice: "Design a Worker Tier Using Claude Haiku"**

*Prompt.* An orchestrating agent hands small jobs to many workers. Some label text, and some operate a desktop application through computer use. Which Claude model do you pick, and what do you watch for?

*A strong answer names the version.* "Haiku" with no number means Claude Haiku 5.5, the current model in that line and the successor to Claude Haiku 4.5. It is intended for high-volume, latency-sensitive work, and sub-agent tasks, routing, classification and extraction all belong to that category.

*It addresses cost.* Claude Haiku 5.5 charges $0.10 for input and $0.50 for output per million tokens while the prompt is 100K tokens or fewer. Beyond that size the rates are $0.50 and $2.50. The candidate should propose keeping worker prompts short instead of forwarding the orchestrator's entire history.

*It questions reused code.* If the workers come from a Claude Haiku 4.5 project, three habits now return a 400: prefilling the assistant turn, sending `budget_tokens`, and setting sampling parameters to non-default values. On API version `2026-10-21` the sampling rule is stricter, and every value is rejected.

*It knows the platform condition.* Desktop workers need the `computer_toolset_20260801` toolset when Claude Haiku 5.5 is called through the Claude API or Google Cloud.

*It plans for refusals.* Safety classifiers on Claude Haiku 5.5 can end a response with `stop_reason: "refusal"`. No server-side fallback exists for this model, so the orchestrator has to notice the refusal and decide what to do with that job.

A weak answer assumes that changing the model name is the whole migration.